Claude Opus 5.5 at its default effort, `medium`, scored 86.6% on Anthropic's internal agentic-coding benchmark and cost $0.84 USD per attempt. Claude Fable 5.2 was run at the same `medium` level and scored 88.9% at $1.34 USD per attempt. The Fable 5.2 score comes from a single run. Costs on this benchmark are stated per attempt, not per solved task.